The complaint from a landscape designer was odd: her Claude cap had gone up, yet her appeal for more usage was still waiting. The studio's script had raised the cap with `POST /v1/organizations/spend_limits` in the Claude Enterprise Spend Limits API.

Setting a limit directly does not transition a pending increase request, the record created when a member clicks **Request more usage** in claude.ai. The fix is `POST /v1/organizations/spend_limit_increase_requests/{id}/approve`. Both endpoints write the same per-user spend limit row, but only approve moves the request to `approved`. This matters because a `pending` request blocks the member from sending a new one.

In the Python SDK, with an Enterprise Admin API key holding `write:spend_limits`:

```python
client = anthropic.Anthropic()

client.beta.organization.spend_limits.increase_requests.approve(
    "slir_01AbCdEfGhIjKlMnOpQrSt", amount="75000"
)
```

Claude Console organizations cannot use this API.